**`CLAUDE_CODE_AWS_CHAIN_RESOLVE_TIMEOUT_MS`**

`CLAUDE_CODE_AWS_CHAIN_RESOLVE_TIMEOUT_MS` raises the time that Claude Code on Amazon Bedrock allows for resolving the AWS credential chain, which is 60 seconds by default. Its value is given in milliseconds. Use it when the chain runs an interactive sign-in that legitimately takes longer, for example browser-based SSO with MFA through a wrapper like `aws-vault`. This example allows 120 seconds:

```bash
export CLAUDE_CODE_AWS_CHAIN_RESOLVE_TIMEOUT_MS=120000
```